**Q: Claude Code won't let me change models. The message ends with `so organization-managed PreModelSwitch hooks could not be checked`. Fix?**

Update Claude Code:

```bash
claude update
```

Versions before v2.1.323 could refuse a model switch with that message. PreModelSwitch hooks are checks that run before a requested switch applies and can block it or ask you to confirm. In current behavior, you can still switch models when a managed plugin or its hooks fail to load: that plugin's PreModelSwitch hooks don't run, though other PreModelSwitch hooks that loaded can still block the switch. To see what failed to load, run `/plugin` and open the **Errors** tab.